**Which telemetry and Web Fetch variables from the Enterprise Admin Console's Claude Code JSON reach Code sessions in Claude Desktop, including remote ones?**

In Claude Desktop 20.24353.0 or later, Code sessions follow these five variables from the `env` object on the **Claude Code** page: `DISABLE_TELEMETRY`, `DO_NOT_TRACK`, `DISABLE_ERROR_REPORTING`, `CLAUDE_CODE_DISABLE_NONESSENTIAL_TRAFFIC`, and `CLAUDE_CODE_DISABLE_WEB_FETCH`. They reach further than most of the JSON. They apply in SSH and WSL sessions, unless a launcher on the host drops them. They also apply on a computer whose Claude Code managed settings don't set `"parentSettingsBehavior": "merge"`, where Code sessions otherwise ignore most of the console's JSON.